`provider_not_allowed` and `unsupported_region` are values that `error.details.error_code` can hold when the Admin API refuses to register a Google Cloud External Storage, Anthropic's record of a bucket for Enterprise Frontier Safeguards (beta) customer-owned storage. The first says that customer-owned storage on Google Cloud Storage isn't available for your organization, so contact your Anthropic account team. The second is solved by using `us-east5` or another region from **Connect storage** in the Claude Console.